**`/autocompact` saved per model**

`/autocompact` is the Claude Code command whose setting is the auto-compact window. Claude Code 2.1.288, released October 2, 2026, changed it to save that window per model. After the change, each model kept its own setting when the user switched models, so a window chosen for one model was stored for that model alone.